# Quiz: Which Companion Does Each Claude Code Flag Need?

Several Claude Code CLI flags depend on another flag. Print mode below means `-p` (`--print`), which runs a query and exits.

**1. What must accompany `--include-partial-messages`?**
Two things: `--print` and `--output-format stream-json`. The flag then adds partial streaming events to the output.

```bash
claude -p --output-format stream-json --verbose --include-partial-messages "query"
```

**2. Can `--maintenance` be used in an interactive session?**
No. It is limited to print mode, where it runs Setup hooks with the `maintenance` matcher before the session: `claude -p --maintenance "query"`. Its sibling `--init` has the same restriction and uses the `init` matcher: `claude -p --init "query"`.

**3. Where does `--json-schema` work, and what does it check?**
It works in print mode only. After the agent completes its workflow, you get validated JSON that matches the JSON Schema you passed. An invalid schema causes an exit with an error. The `format` keyword is accepted as an annotation and gets no client-side validation.

```bash
claude -p --json-schema '{"type":"object","properties":{...}}' "query"
```

**4. Which flag does `--metadata` go with?**
It goes with `--environment`, which creates a cloud session on a self-hosted environment. `--metadata <key=value>` labels that new session for the orchestrator's `--hook-label`. It can be repeated, needs v2.1.328 or later, and must not carry secrets.

```bash
claude -p "Run the build" --environment ccpool_abc123 --metadata size=large
```